**What has to go in the file list for a skill I serve over MCP? Can I include only the supporting files, since the main file's URI is already in the entry?**

No, the main file belongs in the list too. In the Model Context Protocol (MCP) Skills extension, a skill's file manifest (the `resources` field of a skill entry) MUST include `SKILL.md` and every supporting file. Each file needs its URI in `uri`, its SHA-256 digest in `digest`, and its byte size in `size`. One item looks like this:

```json
{
  "uri": "skill://code-review/references/checklist.md",
  "digest": "sha256:dbab2de7bf7db9cc95cb6ce681c3690b26184db39f75b958a0287ca6d9e24e20",
  "size": 65
}
```

The digest is written as `sha256:` followed by the hex value. For generated content, `resources` is `"dynamic"` instead of a manifest.